Lucía runs a telemetry service for a robotics lab, exposed to Claude Code as an MCP server over WebSocket. Whenever someone requests a full day of sensor readings, the connection drops, and an unrelated query running on that server at the same moment fails too.

Claude Code enforces a message size limit on WebSocket servers. When such a server sends one message over 16 MiB, Claude Code closes the connection, and calls in progress on that server fail. That explains why the second query went down along with the oversized one: both were in progress on the connection that closed.

The fix belongs on the server side. As its maintainer, Lucía needs to return less data per message so each one stays under 16 MiB, such as a shorter span of readings per request.